Leo's monitoring dashboard raised an alert overnight. A research assistant he built on the Claude Messages API had `max_tokens` set to 1000, yet one response reported a larger number in `usage.output_tokens`. His check treated that as impossible and flagged it as a bug.

The check rests on a wrong assumption. In `POST /v1/messages`, `max_tokens` is the maximum number of tokens to generate before stopping, and that limit applies to each call to the requested model. Leo's assistant uses server tools, and a request that uses server tools can call the model more than once. As a result, `usage.output_tokens` for the request can exceed `max_tokens` with nothing malfunctioning. Leo should change the alert so that it no longer treats `max_tokens` as a ceiling on `usage.output_tokens` for requests that involve server tools.